**Reference: where the SDK browser and computer toolsets are available**

The browser and computer toolsets let Claude work in a web browser or on a desktop through a driver that the developer supplies. Availability has three dimensions: SDK language, platform, and model.

**SDK languages.** The browser toolset class is in beta in the Anthropic Python SDK and the Anthropic TypeScript SDK. The computer toolset class is in beta in those same two SDKs.

**Platforms.** The status is beta on each of these:

- Claude API
- Amazon Bedrock
- Claude Platform on AWS
- Claude Models on Google Cloud (Anthropic managed)
- Claude Models on Google Cloud (Google managed)
- Microsoft Foundry

The default `Anthropic` client calls the Claude API. For any other platform in the list, create that platform's SDK client in its place.

**Models.** Fourteen model IDs are listed as supported, grouped here by family:

| Family | Model IDs |
|---|---|
| Fable | `claude-fable-5-2`, `claude-fable-5-1`, `claude-fable-5` |
| Mythos | `claude-mythos-5-2`, `claude-mythos-5-1`, `claude-mythos-5` |
| Opus | `claude-opus-5-6`, `claude-opus-5-5`, `claude-opus-5`, `claude-opus-4-8` |
| Sonnet | `claude-sonnet-5-6`, `claude-sonnet-5-5`, `claude-sonnet-5` |
| Haiku | `claude-haiku-5-5` |

As an example of reading the table, a Python team building a desktop agent can name `claude-sonnet-5-6` or `claude-haiku-5-5` and find both listed. `claude-haiku-5-5` is the single Haiku entry, and `claude-opus-4-8` is the one entry numbered below 5.